A choir's sheet-music locker grants access when a new user's address matches a pending invitation. The director wants that match to count only when the address is confirmed.

Signing in with Claude, a Beta Service, supplies the `email_verified` claim in the ID token when the app requests the `email` scope. It is `true` when the person signed in to Claude with one of these:

* Google, which reports the address as verified.
* Their organization's single sign-on (SSO), with an address on one of the organization's verified domains.
* An emailed link or code that Anthropic sent to the address and the person used to sign in.

The claim is either `true` or absent, and it is never `false`. The locker should therefore accept the invitation only on `true` and treat a missing claim at sign-in as unverified.